**When I use the launch-your-agent skill, do I have to ask for Console links, or does Claude offer them?**

Claude is told to offer them unprompted. The launch-your-agent skill is a Claude Code skill for building on Claude Managed Agents (CMA), and its API reference file, `cma-api.md`, instructs Claude to paste Console links proactively whenever something is ready to review. The reference is also specific about which link to give. It notes that deep links work, so Claude should link the particular object that just became reviewable, and not only the list page for that kind of object. After creating an agent, for example, Claude is meant to hand over the URL of that agent's own Console page.